**New admin here. I deployed our plugin settings yesterday. How can I tell whether they landed?**

The check depends on where Claude Code is running. On an individual machine, start Claude Code and run `/plugin`. A successful rollout shows both the marketplace (the catalog you registered) and the plugins in the list.

For CI, run `claude -p` with the flags `--output-format stream-json --verbose` and read the output. Find the `init` event, which lists the loaded plugins under its `plugins` field.

One caution applies to the CI check: `-p` and CI runs install marketplaces and plugins in the background, so a plugin can be missing from the first turn. Setting `CLAUDE_CODE_SYNC_PLUGIN_INSTALL=1` makes the run wait for the install before its first query.